**Inspecting a project's labels without changing them**

Sometimes a Claude Enterprise integration only wants to look: what does this claude.ai project carry now, or did the last change land? A read of its project tags answers both questions and requires just the project ID. The result matches the `project_tags` shape of an update, with an empty `{}` in `tags` when none are set. In the Python SDK, the beta Admin API method is `projects.tags.retrieve`.

```python
import anthropic

client = anthropic.Anthropic()

current = client.beta.organization.apps.projects.tags.retrieve(
    "claude_proj_01KGp4eZNug9ri4kE35RSppq"
)

for key, value in current.tags.items():
    print(f"{key}: {value}")
```